**The chart of my grant options shows me the deadlines, which is lovely, but I always begin drafting too late. Can Claude tell me when to start each one?**

It can. In the same Claude.ai chat, ask Claude to turn the chart into a schedule. Claude takes the deadlines from the grant options chart and writes a week-by-week plan, calculating each start date backward from the submission date. You can limit the request to a window, such as the grants due in the next 90 days:

```text
Turn the next-90-days grants into a submission timeline. Work backwards from each deadline and tell me when to start each one.
```

The result is a schedule you can keep alongside the chart.